**Q: I've got a Claude Code session going on my laptop and I have to step out for an hour. Can I keep working in that same session from my phone?**

Yes, and Remote Control is the feature for it. It is the best option in Claude Code when you want to continue a local session from a phone or another device. Claude Code sessions aren't tied to a single surface, so with Remote Control you can leave your desk and carry on from your phone or from any browser. It isn't limited to phones: if you move to a second computer, a browser there lets you continue the local session too.